**Why plugin paths need a variable**

A Claude Code plugin cannot assume where it will be installed. The location varies with the user's preferences, the conventions of the operating system, and whether installation was through a marketplace, local or through npm. For this reason the plugin-structure skill in Anthropic's plugin-dev plugin says that every intra-plugin path, whether it points to a resource file, a script to execute, a hook command or an MCP server argument, should be built on the environment variable `${CLAUDE_PLUGIN_ROOT}`, as in `${CLAUDE_PLUGIN_ROOT}/servers/server.js`.